Hikers type questions into a trail-planning app and watch answers appear word by word, but the final packing list is fetched in one piece with a larger length limit. The developer assumed each such switch meant resending the entire chat.

No restart is needed. In a Messages API message thread (beta, header `message-threads-2026-08-12`), the server holds the conversation and a continue request carries only new messages. That request may set `max_tokens`, `stop_sequences`, `stream`, `metadata` and `service_tier` differently from the turn before:

```json
{
  "model": "claude-opus-5-6",
  "max_tokens": 16000,
  "stream": false,
  "messages": [{"role": "user", "content": "Write my packing list."}],
  "thread": {"type": "continue", "previous_message_id": "<previous response id>"}
}
```

Other fields can vary too, provided they are neither create-only (`system`, `tools`) nor fixed (such as `model` or `thinking`). `fallbacks` is an edge case with its own handling.